`always_ask` is a permission policy type in Claude Managed Agents, one of three alongside `always_allow` and `auto`. Of these, `auto` is the type that can end in any of three possible outcomes. Policies are set through per-tool configuration, so one agent's tools need not all share a type, and custom tools are covered too. Two event fields, `evaluated_permission` and `evaluation`, belong to the permission policy feature.